Fetch, exchange, call: those are the runtime steps for an Azure workload that reaches the Claude API through Workload Identity Federation. It obtains a token from Microsoft Entra ID, swaps it for an Anthropic access token at `POST /v1/oauth/token`, and sends requests to Claude with the result. Exchanging and refreshing can be left to the Anthropic SDK. Where the SDK's option takes a provider, each refresh triggers another call to it. What you supply to get this behavior is an identity token provider.